**I always assumed thinking and a strict output schema were mutually exclusive, since the model is locked into the format. Wrong?**

Yes, that assumption is off for Claude Opus 5.5 and the other Claude 5.5 and earlier models. With structured outputs, the API compiles your JSON schema into a grammar, but the grammar's state resets between sections of the response. Because of that reset, thinking stays free of the schema: Claude isn't held to your properties, types or enum values while it reasons. You don't need to loosen a schema or drop required fields to leave room for thinking on these models, which include Claude Mythos Preview and everything numbered 5.5 or lower.